Windsor.ai for Social Media is a plugin listed in the Claude marketplace. Its listing describes it as a way to publish and manage organic social media from Claude, with the work going through Windsor.ai. The platforms it names are Instagram, Facebook Pages, LinkedIn company pages, Threads and Google Business Profile, and the plugin covers posting, replying and reporting.